**Only allowed accounts can be linked**

**Only allowed accounts can be linked** is a setting on the Git providers page for Claude Team and Enterprise plans, and it is off by default. Turned on, it restricts which github.com organizations and personal accounts can be linked to the Claude organization. The restriction binds Owners as well as members: if only `example-corp` is allowed, neither can link a member's personal account. Accounts linked earlier keep working until someone unlinks them, even when they aren't allowed.